**`.data()` and `.asGitHubRepository()` on a resource listing**

`.data()` exposes the entries returned by `client.beta().sessions().resources().list(session.id())`, the Java call that lists the resources of a Claude Managed Agents session. Resources are the things mounted on that session. Calling `.asGitHubRepository()` on one entry reads it as a GitHub repository, and `.id()` on the result gives the resource ID.

```java
var listed = client.beta().sessions().resources().list(session.id());
var firstEntry = listed.data().get(0);
var repoResourceId = firstEntry.asGitHubRepository().id();
```

That ID is what `resources().update(...)` expects when the repository's token is rotated.